Month-end numbers at a coworking-space concierge vendor look wrong: requests meant for the spaces' accounts appear to have landed on the vendor's own.

Linked billing on Claude Platform (built on beta Claude Platform OAuth) has two known causes when you call Claude with a customer's access token. One is a lingering `ANTHROPIC_API_KEY`. The `ant` CLI, and an SDK client that reads the token from `ANTHROPIC_AUTH_TOKEN`, send that key instead, so unset it wherever the customer's token is used. The other is a lookup that finds no token. Given a null token, the Anthropic SDK might fall back to your own credential. Stop before building the client, as in this Python check:

```python
if customer_access_token is None:
    raise RuntimeError("No token for this customer")
client = anthropic.Anthropic(auth_token=customer_access_token)
```